`fine-grained-tool-streaming-2025-05-14` is a beta header for fine-grained tool streaming, and it cannot be combined with a toolset entry. A request to Claude Haiku 5.5 that sends it along with an entry such as `computer_toolset_20260801` returns a 400 error. Remove the header, and add this setting to every user-defined tool that needs fine-grained streaming:

```json
"eager_input_streaming": true
```